Claude Code, the Claude API and the models all change over time, so an example built on them can stop working. The Anthropic DevRel team gives this warning about its own shared setups, skills and demos: each one is offered as-is, unsupported, and without any promise that it still runs. Those terms cover every entry in the GitHub repository anthropics/claude-code-playground, even though the team maintains it.